**Q: Why don't my gitignored build files appear when I type @ in the Claude Code panel in VS Code?**

That's the effect of `claudeCode.respectGitIgnore`, a Claude Code VS Code extension setting that defaults to `true`. It excludes files matching your `.gitignore` patterns from @-mention suggestions for workspace-relative paths.

The setting also keeps those files out of selection context in the chat panel: when VS Code's `search.useIgnoreFiles` is on as well, selecting text in a git-ignored file adds at most the file's path, not the text. That selection filter covers the chat panel only. If you run the Claude Code CLI in VS Code's integrated terminal, Claude can receive text selected in such files.